**Does subscribing on Google Cloud plug into the Anthropic organization we already have?** *I figured our approvals and settings would come along.*

They don't come along. Setting up Claude Models on Google Cloud (Anthropic managed), the Claude API run by Anthropic and reached through your Google Cloud project, creates a new Anthropic organization. It is separate from any organization your company already has, including a Claude Enterprise one.

Two consequences follow. Some beta features are open only to selected organizations, and the new organization needs its own access to each of those. HIPAA readiness isn't inherited from another Anthropic organization either. If you enable it on the new organization, the configuration is permanent, and no administrator can disable it.